**Q: Our managed settings have had `CLAUDE_CODE_GATEWAY_HINT_HEADERS=1` for a while. I assume our gateway gets the new checksum header from Claude Code without us changing any setting. Correct?**

Correct. Claude Code 2.1.327 added `x-claude-code-managed-settings-checksum` to the gateway hint headers, and it is sent wherever managed settings set this variable:

```
CLAUDE_CODE_GATEWAY_HINT_HEADERS=1
```

That includes deployments whose managed settings already set the variable before the release. In your case, no new switch has to be flipped, and the header comes with version 2.1.327. The condition to remember is where the variable is set: the header is tied to managed settings setting `CLAUDE_CODE_GATEWAY_HINT_HEADERS=1`.